**Building an advice panel in Python, step by step**

This walkthrough adds an advice panel to a client for Claude Managed Agents (beta, header `managed-agents-2026-04-01`). An advisor is a model that a session's primary thread consults mid-turn, and it isn't available on Amazon Bedrock. The helpers below treat each event as a Python dictionary.

**Step 1: recognize the consultation.** The platform spawns a separate thread for each consultation and gives it the reserved name `anthropic.advisor`. Lifecycle events hold that name in `agent_name`, and the advice event holds it in `from_agent_name`. Java and PHP spell these `agentName` and `fromAgentName`; C# and Go use `AgentName` and `FromAgentName`. Consultations produce no `agent.tool_use` events, so a filter on tool calls would miss all of them.

```python
ADVISOR = "anthropic.advisor"

def is_advice(event):
    return (event["type"] == "agent.thread_message_received"
            and event.get("from_agent_name") == ADVISOR)
```

**Step 2: fill the panel on the advice event only.** The typical sequence is `session.thread_created`, `session.thread_status_running`, `agent.thread_message_received`, `session.thread_status_idle` with `stop_reason: end_turn`, and `session.thread_status_terminated`, since the thread ends itself. The order has an exception: the advice may arrive after the idle and terminated events. A panel that finalizes on termination can therefore drop the advice, so keep listening.

**Step 3: branch on block type.**

```python
def panel_state(blocks):
    if any(b["type"] == "redacted" for b in blocks):
        return "advice delivered, hidden from clients"
    if any(b["type"] == "text" for b in blocks):
        return "advice readable"
    return "nothing to show"
```

Keep both branches even if your advisor currently returns only one kind. Redaction is the advisor model's policy, and it can change while the API stays the same.

**Step 4: never echo the placeholder.** If the interface lets users quote earlier content into a new message, strip `redacted` blocks first. An event from a client that contains one is rejected with a 400 validation error.